**Q: New to this. I want to watch Claude's response arrive bit by bit but still end up with a parsed object of my own class. How do I do that in v1 of the Anthropic Python SDK?**

Use the streaming helper, `client.messages.stream()`, and give it your class through `output_format`. It supports the same structured output types as `messages.parse()`. Here `Order` stands for your class:

```python
with client.messages.stream(..., output_format=Order) as stream:
    for event in stream:
        ...
    order = stream.get_final_message().parsed_output
```

The loop lets you handle events as they come in, and the final message's `parsed_output` holds the parsed object. Don't reach for `messages.parse(stream=True)`: `parse()` is always non-streaming, and version 1 removed that argument. In v1, `output_format=` accepts only a type, so a raw schema dict goes in `output_config={"format": {...}}`.